An operations manager at a mid-sized logistics firm runs her whole team's day through Microsoft Teams. A friend at another company mentioned using a Claude product inside Slack, and she wondered whether it was limited to Slack or whether her own team's chat tool would get it too.

The product her friend meant is Claude Tag. Slack is where Claude Tag launched, and Anthropic announced that it is also coming to Microsoft Teams. The announcement, on a Claude Tag Teams waitlist page at claude.com, reads: "Claude Tag launched in Slack, and is now coming to Microsoft Teams."

For the manager, the tense of that sentence matters. The Slack launch is described as something that already happened, while the Microsoft Teams version is described as coming. The page carrying the announcement is at https://claude.com/form/claude-tag-teams-waitlist.